**Moving between clouds without leaving a stable feature behind**

A team that reaches Claude through Microsoft Foundry, through Amazon Bedrock (bedrock-runtime included), through Claude Platform on AWS, or through Claude Models on Google Cloud in either its Anthropic managed or Google managed form finds the same status as on the Claude API itself: thinking is stable on all of them. On data retention, thinking qualifies as eligible for ZDR, short for zero data retention. That eligibility has a caveat, namely the restrictions placed on Covered Models.